**Test a Telemetry Destination (Claude API)**

Test a Telemetry Destination is an endpoint in the beta organization part of the Claude API reference. Its method is POST and its path is:

```
POST /v1/organizations/telemetry_destinations/{destination_id}/test
```

The `{destination_id}` segment holds the ID of the telemetry destination being checked. Calling the endpoint makes the Claude API send a single test span to that destination and return a report of how the destination answered.